After receiving a summary block from the Claude API, some applications remove the summarized messages themselves and put the block at the front of `messages`. They obtained that block by choosing a moment and sending a request with the top-level `compaction` parameter under the `compact-2026-09-04` beta header. This pattern is compaction on demand, a beta feature, and conversations that use message threads cannot use it.